A sailing club's volunteer webmaster, Inés, has a Python weather lookup called `get_weather`. Her site already has its own job system, so she wants Claude to be offered the lookup while her code does the actual calling. A function decorated with `@beta_tool` in the Anthropic Python SDK supports this: it can be passed straight to the API in the `tools` list, and she implements calling the tool herself.

```python
message = client.beta.messages.create(
    tools=[get_weather],
    max_tokens=1024,
    model="claude-sonnet-5-6",
    messages=[{"role": "user", "content": "Is it windy at the marina today?"}],
)
```

The same decorated function has a second use. Should Inés decide that writing the calling code is not worth it, she can hand `get_weather` to the SDK's tool runner, `client.beta.messages.tool_runner()`, which calls tools defined with `@beta_tool` automatically.